**Is there an "add range" call for Claude's IP allowlist? Our list holds `198.51.100.0/24` and `203.0.113.0/24`, and I need `2001:db8::/48` on it too.**

The beta Admin API (header `anthropic-beta: admin-ip-allowlist-2026-10-22`) handles this with a write that replaces the whole list, so your request has to carry all three ranges. With the Python SDK:

```python
client = anthropic.Anthropic()

current = client.beta.organization.ip_allowlist.retrieve()

client.beta.organization.ip_allowlist.update(
    ip_ranges=["198.51.100.0/24", "203.0.113.0/24", "2001:db8::/48"],
    ip_ranges_version=current.ip_ranges_version,
)
```

Nothing is merged with what was stored before. Sending `2001:db8::/48` without one of the two existing ranges asks the API to remove that range. Because every omitted range is removed, a single request can block your organization's users and your other systems.